Turning a company's reported history into a comprehensive Excel model with projections and scenarios is one stage of an equity research workflow published by Anthropic. Claude first pulls out the historical financials and then constructs the model on top of them. The stage that sets out this job is Task 2 (Financial Modeling) of the initiating-coverage skill, found in the equity-research vertical plugin of the anthropics/financial-services repository on GitHub.